**Writing the approval branch of my Ruby event loop for Claude Managed Agents. Hardcoding `result: "allow"` seems simplest. Any objection?**

Yes: never answer `allow` to every paused call. Under the `auto` permission policy a tool call can pause and wait for approval, and the code streaming the session's events has to answer it. That answer should come from a person or from a rule you write. When nobody is watching the run, answer `deny`.

```ruby
if event.evaluated_permission == :ask
  client.beta.sessions.events.send_(
    session.id,
    events: [{
      type: "user.tool_confirmation",
      tool_use_id: event.id,
      result: approve(event) ? "allow" : "deny"
    }]
  )
end
```

This check goes in the branch for `:"agent.tool_use"` and `:"agent.mcp_tool_use"` events. `approve` is your own method, and it should return false for unattended runs.